Elena, a controller at a retail chain, keeps getting asked why a forecast line changed and what assumptions sit under it. She wants to check whether Claude, once connected to her planning platform, has tools aimed at the plan's structure and not only at raw tables.

The Abacum plugin for Claude lists five planning and analysis tools on its marketplace page:

```
abacum_get_models
abacum_get_model_logic
abacum_get_scenarios
abacum_get_variables
abacum_get_variance_analysis
```

It also lists three tools whose names refer to spaces:

```
abacum_list_spaces
abacum_list_space_tables
abacum_get_space_table
```

For Elena's question, `abacum_get_variance_analysis` and `abacum_get_model_logic` are the names that line up with Abacum's description of the plugin, which mentions seeing the variance behind what moved and the model logic behind every number.